**Letting Claude work in email, calendar and other apps**

To have Claude search an inbox, quote from a file in a drive, or act in a calendar, chat tool or CRM, a person links that app a single time, and the link then serves all of their conversations. Searching and quoting come with it, while Claude writes changes back only in the places the person has permitted. These links are called connectors, and they are an option in the + menu of Claude.